A front-end developer at an events company is building an admin dashboard where colleagues request new team areas. Her lookup table of failure reasons was copied from past logs, and unfamiliar values keep showing up as "unknown".

The dashboard uses Create Workspace, a beta endpoint of the Claude API (`POST /v1/organizations/workspaces`), which reports its code in `error.details.error_code`. Besides codes such as `approval_required` and `storage_verification_failed`, it can return these ten, each with HTTP 400:

- `access_transparency_required`
- `baa_confirmation_required`
- `external_key_validation_failed`
- `external_key_validation_timed_out`
- `grant_required`
- `key_profile_mismatch`
- `organization_not_eligible`
- `storage_profile_mismatch`
- `user_profile_not_found`
- `workspace_policy_violation`

She can add all ten to her table so that the dashboard recognizes them by name. A default entry is still needed, because the endpoint can also return the general HTTP errors.